Two file formats cover all the component types in a Claude Cowork plugin. Markdown with YAML frontmatter is used for skills (`skills/*/SKILL.md`), agents (`agents/*.md`) and legacy commands (`commands/*.md`). JSON is used for MCP servers, defined in `.mcp.json`, and for hooks, defined in `hooks/hooks.json`. For the full schema of any one type, the place to look is `references/component-schemas.md` inside Anthropic's create-cowork-plugin skill.